To change or remove a single Zoom Phone call recording, an integration needs that recording's `recordingId`. Updating the status is done with `PUT /phone/recordings/{recordingId}/status`, named `UpdateRecordingStatus`. Updating the auto delete field is a `PATCH /phone/recordings/{recordingId}` request, which the API calls `UpdateAutoDeleteField`. Deleting the recording is `DELETE /phone/recordings/{recordingId}`, with the operation ID `deleteCallRecording`. The three entries sit in the Recordings table of the Zoom plugin's Phone reference, a partner-built file in anthropics/knowledge-work-plugins.